> My script quit on `retries_exhausted`. An hour later I opened the session and found an answer from the agent that the script never captured. Nobody messaged it. How?

Claude Managed Agents (beta) can leave that idle without help from you. If a workflow run has ended and the agent has yet to read its result, the server begins a new turn with no client input. The session returns to `running`, and that turn is the likely origin of the answer you found.

A loop that breaks on `retries_exhausted` exits even when this new turn is about to start, so it misses whatever follows. Handle the stop reason in your own code: if the session goes `running` again, keep reading and wait for the next `session.status_idle` before you decide anything about the result.